A developer on a web-research assistant compares a flagged exchange fetched from Anthropic with the copy in her own request log. The comparison fails: a long link has shrunk to a domain name, and an uploaded PDF appears as a placeholder. She suspects a bug in her code.

These differences are expected. A flagged message read through the Safety Cases API (beta, part of the Compliance API) returns the stored request and response in `details.content`, and that content is not an exact copy. Anthropic cuts some URLs down to their host. It redacts MCP server tokens and removes thinking blocks. It can also replace an image or a document with resized images or a placeholder.

Byte-for-byte matching against her log will therefore break. She can match records on `details.message_id` instead, provided that her log stores message IDs.